**`anthropic-version` and `Content-Type` for Update Google-Managed Project Data Controls**

`anthropic-version` and `Content-Type` are two of the headers in Anthropic's sample call to Update Google-Managed Project Data Controls, the beta Claude API endpoint that changes a Google Cloud project's encryption key and storage bucket settings. The sample sets the version to `2026-10-21` and the content type to `application/json`:

```bash
-H 'Content-Type: application/json' \
-H 'anthropic-version: 2026-10-21'
```

For this endpoint, `anthropic-version` is an optional string header. The same call also carries `anthropic-beta: google-managed-data-controls-2026-09-01` and an `Authorization: Bearer` credential.